Reviewing the close for a company that buys from European suppliers, a controller sees a consulting accrual of exactly $50,000 and a euro payment converted at a rate she doesn't recognize. Neither entry is unbalanced, yet both make her pause.

Both concerns appear among the common errors listed in the journal-entry-prep skill of Anthropic's finance plugin. Round-number estimates are suspiciously round amounts that may not reflect actual calculations; the skill says "may," so a round figure prompts a look at the supporting calculation rather than proving an error. Incorrect FX rates, where FX means foreign exchange, are foreign currency entries that use the wrong exchange rate or the wrong date. The controller can ask how the $50,000 was derived and confirm both the rate and the date used for the euro entry.